**I was taught to always keep a holdout set. Should I reserve some eval tasks for the final confirmation run when I'm searching for a faster Claude setup?**

Only under one condition. A measured latency search ends with a final re-run of the chosen results, and you set tasks aside for it only if both sets, the tasks used in the search and the tasks held out, still have enough tasks for the percentile you chose to measure. If splitting would leave either set too small, don't split. The final re-run is then a fresh pass over the same tasks the search used, and the report states that. Settle this choice alongside the decision rules, before the first comparison.